`claude mcp get`, a Claude Code command for MCP (Model Context Protocol) servers, was changed in version 2.1.346 to hide secret values. It hides both secret header values, such as `Authorization` tokens, and secret environment values. Scripts that read those values from the command now get this placeholder instead:

```
[REDACTED]
```